**Capturing, mirroring and spotlighting video in the Zoom Video SDK for Web**

A screenshot of video in a Zoom Video SDK for Web session is delivered as a `Blob` inside a promise, and the method that takes it is `screenshotVideo`, with an optional user ID. Spotlighting a participant requires that participant's ID, passed to `spotlightVideo`. Mirroring is controlled by an `enable` argument given to `mirrorVideo`. All three calls are made on the `Stream` object that `getMediaStream()` returns once the session has been joined.

```typescript
const shot = await stream.screenshotVideo(); // Blob
stream.spotlightVideo(userId);
stream.mirrorVideo(enable);
```